Over eight years, the self-hosted wiki that Gunnar develops has collected plugins, legacy endpoints, and options that few people use. He isn't hunting a particular bug today. He wants to know how much of the code an outsider can get at, and what he could switch off or remove.

An attack surface analysis, offered by the Claude Security plugin for Claude Code, answers that question. It examines the parts of a project that an attacker can reach, called the attack surface, and proposes changes to shrink it. Gunnar starts Claude Code at the root of his repository, in auto mode where it's available, and enters:

```text
/claude-security:attack-surface-analysis
```

The run may take a long time and use a significant number of tokens. It doesn't replace a scan, which looks for vulnerabilities. He should treat its findings and any patches as untested until he checks them himself.